Deleting a Deprecated feature from the Model Context Protocol (MCP) specification does not call for a second proposal. Community review has already happened at the earlier step, when the deprecation SEP settled whether to retire the feature and where implementers should migrate. By the time that proposal reaches Final status, removal is a commitment and its earliest date is fixed, so another SEP would be process for its own sake. This rule, a SEP to deprecate and none to remove, is part of SEP-2596, the Specification Feature Lifecycle and Deprecation Policy created 2026-04-17.